**Timeline: from the Built with Opus 4.7 hackathon to the planned pilots**

**The hackathon.** Anthropic ran Built with Opus 4.7 as a virtual Claude Code hackathon. Bedirhan Keskin's Medkit, a medical training tool, finished first. Alexis Chapellier's Wrench Board, for electronics repair, finished second, and Paula Vásquez-Henríquez's Maieutic, for computer science education, finished third. Other winning projects dealt with interactive play, home repair and factory maintenance.

**After the event ended.** Researchers at the University of Houston contacted Vásquez-Henríquez about co-authoring a paper, and she was directing her prize credits toward further development of Maieutic. She said the week had shown her that the gap between understanding a problem and shipping a tool for it has collapsed. "The people closest to real problems can now build for them directly," she said. Her advice to other builders was "Think before you build."

**The week before June 15, 2026.** Anthropic hosted another hackathon, Claude Build Day. Builders gathered in San Francisco for this one and put their ideas to work using Claude Opus 4.8.

**June 15, 2026.** While still waiting to see what the Claude Build Day participants had built, Anthropic published its interviews with the Built with Opus 4.7 winners.

**Planned as of that date.** Four organizations were set to start running pilots of Medkit in the coming weeks: three medical faculties and one pharma company, all based in Istanbul. The next phase for Wrench Board was to build a community of electronics repairers interested in trying the app and of experts able to enrich it with their field experience.